Flexpa's connector for Claude draws health records from three kinds of sources, according to its Claude marketplace listing: major payers, provider organizations and health information networks. The records are normalized, which the listing says is done "so the same questions work across sources." A user therefore does not need one way of asking for payer data and another for provider data.